Priya is building a scheduling tool for a dental practice whose staff keep their appointments in Zoom. Before she writes any code, she wants one list of every calendar call she can make, and she wants to know that the list was not typed up from someone's memory.

The partner-built Zoom plugin for Claude, in the GitHub repository anthropics/knowledge-work-plugins, contains such a list. Its rest-api skill includes the file `references/calendar.md`, an endpoint inventory for the Zoom Calendar API. The file mirrors the official Zoom API Hub OpenAPI document for the Calendar product area, and its methods and paths are generated from that document's `paths` object. Each entry gives an HTTP method, an endpoint path, a short summary and an operation ID. Priya finds the file at:

```
partner-built/zoom-plugin/skills/rest-api/references/calendar.md
```